**Q: If I can't answer part of the Claude for Manufacturing onboarding interview, setup stops until I find out, right?**

No. Nothing in that interview blocks setup. The `onboarding` skill of the Claude for Manufacturing plugin divides its questions into configuration groups, such as systems, time configuration and commercial rates, and every one of those groups can be deferred. A group you defer goes on the gaps list, the record of what is still missing, and the entry names the skills that the gap affects. The whole interview is designed to be answerable in one sitting, but you can finish setup with some groups still outstanding.